An MCP server developer who wants to support agents from any agent platform can use the protocol extension, and there is also the option of accepting grants from Claude Managed Agents. For builders of agent platforms or other tools, the path is to read the specification and follow its development on GitHub. These are the adoption routes that Anthropic gave on December 8, 2026 for Workload Authorization Grant (WAG), an open OAuth-based standard that gives agents a traceable identity and scoped access.